The effort setting has little influence on how long an assistant turn response from Claude Fable 5.2 is. Its job lies elsewhere: it changes how much the model thinks, how many tool calls it makes, how long a turn takes, and how many tokens it uses. Moving from `high` to `low` is therefore not a dependable way to get shorter answers. To alter the length or tone of replies, say what you want in the prompt.